A scheduled deprecation in the Model Context Protocol leaves traces in four places. Readers of the specification prose find a deprecation notice, and readers of `schema.ts` find a `@deprecated` JSDoc tag on the feature's entry; both point to the deprecation SEP and name the revision where it takes effect. The `changelog.mdx` of that revision lists the feature beneath "Deprecated". The deprecated registry gets a row with the SEP, revision, migration path and earliest removal. These draft changes are set out in SEP-2596, created 2026-04-17 and Final.